**A prompt for a vendor risk review in Claude Cowork**

This suggested prompt runs a vendor risk review once Claude has access to a folder with the vendor's documents and the company's risk framework:

```
Score this vendor's SOC 2, security questionnaire, DPA, and MSA against our risk framework. Write the review memo with a clear go or no-go and the required mitigations with owners. Cite the source document and section for every finding.
```

It tells Claude what to score, what to score it against, what decision to deliver, and how to support each finding. DPA and MSA stand for data processing agreement and master services agreement.